**`opentelemetry-api` and the `anthropic` Python package**

`opentelemetry-api` is the OpenTelemetry interface package and the only OpenTelemetry package that the `anthropic` Python package depends on. It records nothing by itself. To trace Claude requests (a beta feature as of October 13, 2026), install `opentelemetry-sdk` and an exporter alongside `anthropic`. The Claude Cookbook OpenTelemetry notebook of that date, which requires Python 3.11+, uses this command:

```bash
pip install -qU "anthropic>=1.14.0" opentelemetry-sdk opentelemetry-exporter-otlp-proto-http python-dotenv
```